`not_checked` has several causes in the beta file checks of Claude Enterprise Inference hooks. A file frame gives this `sensitivity_labels.type` answer when Anthropic didn't read an upload's Microsoft Purview labels or the read didn't finish. Anthropic can skip a read, a read can be slow or fail, and a file can be built to make it fail. While Anthropic pauses label reads, which are part of the beta, files that can hold a label answer this way too. An AI security server that denies it blocks harmless files at times, and one that allows it lets labeled files through in those cases.